**How quickly does the Kubernetes dispatcher notice that I paused an agent, and can it miss the pause altogether?**

In a Kubernetes deployment of self-hosted Claude Managed Agents, the dispatcher runs its check every 5 minutes. It records an agent's pause only while `dispatcher.retentionDays` is above `0`; at any other time the pause goes unrecorded. That record is what makes the retention days for session `/workspace` files restart from zero, so without it idle time can keep counting while the agent is paused.

Your release version adds one more thing to verify. If you aren't running the latest release, check whether `dispatcher.retentionDays` can delete files during the pause itself.